**One edited tool description and the rest of a Claude cached prompt**

An engineer changes a tool description in a Claude Messages API request whose tools, instructions, documents and chat history were cached as separate segments. The tools are the first segment, so all four become invalid. Had the edit been in the chat history, the last segment, the three before it would have remained usable. Invalidation runs forward from the point of change and never backward, which is the rule for prompt caching with multiple `cache_control` breakpoints.